**The five safety steps of the computer toolset**

The computer toolset, in beta in Claude's Python and TypeScript SDKs, needs five steps before a driver (your desktop-operating class) touches anything but a throwaway machine:

1. Isolate the desktop.
2. Gate actions that have real effects with `confirm`, your approval callable.
3. Keep terminals, run dialogs and launchers away unless the task needs one.
4. Refuse input that the desktop shouldn't honor.
5. Treat the screen as untrusted.

The SDK applies step 2 alone, using the callable you pass. Your driver and deployment own the others. The computer use tool's security considerations hold as well.